**We clicked through the standard BAA in the Claude Console instead of negotiating one. Do we still have to read it feature by feature?**

Yes. Your signed Business Associate Agreement (BAA) is the official source of truth for which Claude API features are covered, and that holds for both setup paths:

- **Standard BAA:** eligible organizations enable HIPAA readiness themselves in the Claude Console.
- **Negotiated or custom BAA:** you contact the Anthropic sales team, and Anthropic executes the BAA and enables HIPAA readiness for your organization.

On either path, check the BAA before you send protected health information (PHI) through a feature. A request that succeeds doesn't prove coverage, so the API's behavior can't replace that check.